**Who moves a refused request to another model?**

Either the application or the server can do it. A developer on Claude Platform may write the logic directly, checking for a refusal and then sending the request to a second model. Alternatively, the handoff can occur on the server, where a different model takes over the response. The first route is fallback in the developer's own code, and the second is called server-side fallback. Each route has its own Claude Platform example, complete with a sample and result.